Nadia builds a study assistant whose requests always open with the same long course syllabus. She wants to mark where that unchanging part ends so it can be cached, and her code sometimes produces blank text pieces that she isn't sure are allowed.

In the beta Claude Messages API (`POST /v1/messages`), a text content block has `type: "text"` and a `text` string of at least 1 character, so she should filter out empty pieces.

```json
{"type": "text", "text": "Syllabus: Week 1 covers cell structure."}
```

The block also takes two optional fields: `citations`, and `cache_control`, which creates a cache control breakpoint at that block. She adds `cache_control` to the syllabus block. If the syllabus later arrives in another form, image, document and search result blocks accept an optional `cache_control` as well.